**Form of a proposed change**

A proposed change in `/claude-api hillclimb` is the edit applied to a Claude app before the eval runs again, and it need not be prose. Three other forms are available: a worked example, a code snippet and a concrete helper script. The test for choosing among them is which would guide the model better. Where one of these beats an extra paragraph of instructions, it is written in place of the paragraph. The form is a free choice unless the user objects.